**Q: I'm new to ECS. I already made a task role for Claude apps gateway, so why is there a second role in the AWS example?**

The two roles serve different parties. The task role is what the gateway uses to call Amazon Bedrock. The execution role, named `claude-gateway-execution` in the example, is used by the ECS agent itself to pull the gateway image from Amazon ECR and inject values from AWS Secrets Manager.

It needs the AWS managed policy:

```bash
aws iam attach-role-policy --role-name claude-gateway-execution \
  --policy-arn arn:aws:iam::aws:policy/service-role/AmazonECSTaskExecutionRolePolicy
```

It also needs a policy allowing `secretsmanager:GetSecretValue` and `secretsmanager:DescribeSecret` on three secrets: `gateway-jwt-secret` (JWT signing key), `gateway-oidc-client-secret` (OIDC client secret) and `gateway-postgres-url` (Postgres URL). On EKS, an IRSA role takes the place of both ECS roles.